Mei, a sales operations lead at a Zoom partner, wants her team's tool to record a new sales opportunity with Zoom, show which Zoom campaigns it could be linked to, and display the ones already on file. The Deal Registration tag of the Zoom Commerce API handles this, according to the Commerce reference in the partner-built Zoom plugin (GitHub repository anthropics/knowledge-work-plugins).

```
GET  /commerce/campaigns
POST /commerce/deal_registration
GET  /commerce/deal_registrations
```

`getCampaigns` retrieves all valid Zoom Campaigns that a deal registration can be associated with. `createDealReg` creates a new deal registration for a partner, using the singular path `deal_registration`. `getAllDealRegs` gets all valid deal registrations for a partner, using the plural path `deal_registrations`. Each path follows the base URL `https://api.zoom.us/v2`.